A **CA fingerprint** shows whether two Claude Enterprise MCP tunnel installs use the same certificate authority (CA). After a domain or ID correction that involved another tunnel (the wrong tunnel), print the fingerprint for the corrected install and for each of the wrong tunnel's installs, using each one's own install name. Include stopped installs. If another install on the wrong tunnel prints the same fingerprint, keep the corrected install's CA on that tunnel.